Scores given on a 1–5 scale, a 1–10 scale and in raw units are inconsistent, so they are normalized and the normalization is shown to the reader. A second hazard in comparing design options is a gap between two of them that is within noise; there, the closeness is stated outright and no false winner is declared. Both behaviors are specified in `trade-study-report`, a skill from the Claude for Manufacturing plugin.